When a telemetry destination on Claude Platform on AWS has its **Workspaces** option set to **Selected**, individual workspaces are attached or detached at `/v1/organizations/telemetry_destinations/{id}/workspaces/{workspace_id}`. Detaching with `DELETE` needs the IAM action `RemoveTelemetryDestinationWorkspace`, and attaching with `POST` needs `AddTelemetryDestinationWorkspace`. Viewing a destination's workspaces through `GET /v1/organizations/telemetry_destinations/{id}/workspaces` is a third permission in the `aws-external-anthropic` namespace, the account-scoped `ListAccountTelemetryDestinationWorkspaces`.